A support team manager at a software company is curious whether the history of her Claude organization shows only changes, or also the times someone looked up staff accounts. The Claude Compliance API activity feed records such reads as well. The `org_user_viewed` activity notes that an organization user was viewed, and its `user_id` field holds the tagged ID of that viewed user. The `org_users_listed` activity notes that the organization's users were listed; it has no `user_id` field. Each entry includes an `actor` field. She can retrieve just these two types:

```
GET /v1/compliance/activities?activity_types[]=org_user_viewed&activity_types[]=org_users_listed
```

Because a short page can still have `has_more` set to `true`, she keeps paging until it is `false`.